**The review step in clinical-note-extract**

The clinical-note-extract skill belongs to the healthcare plugin in Anthropic's GitHub repository anthropics/healthcare. It takes one or more clinical notes and a schema, meaning a list of variables to extract, and returns one record per note. Step 4 of the skill, called review output, has a two-part goal. It first presents the extraction in a form that a clinical reviewer can verify line by line in seconds, and it then hands off the structured JSON.

The centre of the step is a review table. Each variable in the schema gets one row, and the rows follow the order of the schema. Five columns describe each row: variable, value, assertion, span and status. The span is the verbatim wording from the note that supports the value. In the skill's sample table, the variable `home_o2` has the value `true`, the assertion `present` and the span "on 2L home O2".

Because the quoted wording sits beside the extracted value, the span column lets a reviewer accept or reject each row without re-reading the note. A reviewer who sees 47 % for `fev1_percent_predicted` next to "FEV1 47% of predicted" can compare the two directly.

Those judgments have a second use. When the skill runs inside a pipeline that captures a reviewer's accept/reject decisions, it tells Claude to preserve them. The skill treats the decisions as gold labels, the reference answers for evaluating and improving the skill.